Replaying an eval case where a Claude app used one tool means storing the steps in the order they happened: system prompt, user message, tool invocation, tool output, final reply. The claude-api skill's eval format writes them as a JSON list with the `role` values `system`, `user`, `tool_call`, `tool_result` and `assistant`, placing each turn's text in `content`. The opening two entries look like this:

```json
[
  {"role": "system", "content": "You are a helpful trading assistant."},
  {"role": "user", "content": "What's AAPL trading at?"}
]
```

The finished list is the case's trace file, `traces/<id>_rep<k>.json`.